**Q: We already send a survey after each chat with our Claude support bot. Is sentiment analysis redundant, then?**

The two are separate business-impact metrics, each with its own method and goal. Your survey feeds the customer satisfaction score (CSAT), which captures how satisfied customers are with the chatbot interaction and is usually collected through post-interaction surveys. Aim for 4 out of 5 or higher.

Sentiment maintenance looks at the conversation itself. Run a sentiment analysis tool at the beginning and again at the end of each conversation, then compare the readings to see whether Claude kept the customer's sentiment steady or improved it. The goal is maintained or improved sentiment in 90 percent of interactions.